# Configuration review: a draft managed profile for in-app AWS sign-in

An administrator has drafted a managed configuration for Claude Desktop on 3P with Amazon Bedrock. The goal is in-app AWS sign-in, where users authenticate through IAM Identity Center inside the app. The draft sets three of the four `inferenceBedrockSso*` keys, still contains an `inferenceBedrockBearerToken` from a proof of concept, leaves `inferenceCredentialKind` unset, and targets two groups that need different Amazon Bedrock permissions.

**Comment 1: three keys are not enough.** The **Sign in with AWS** page shows at first launch only when all four keys have values. With one absent, in-app sign-in stays off.

**Comment 2: the leftover token would take over.** When the key set is partial and `inferenceCredentialKind` is unset, the app uses whichever other credential the configuration offers. Here that is the shared bearer token, which gives no per-user identity in CloudTrail. Had the draft contained no other credential, the app would report that no credential is configured.

**Comment 3: set the credential kind.** With `inferenceCredentialKind` set to `interactive`, a missing key becomes visible. The app treats the partial configuration as invalid, writes an error to the log naming the keys that are missing, and does not connect until they are supplied.

**Comment 4: one profile cannot serve both groups.** In-app AWS sign-in allows one account and one role per deployment. Everyone who receives a given managed configuration signs in to the same AWS account and assumes the same permission set. Split the draft into distinct configuration profiles, each with its own `inferenceBedrockSsoRoleName` value.